Text quoted from a file, a message, or a tool's output can end up in the application logs of Claude Desktop on third-party (3P), as can the names of files, folders, chats, and tasks. Automatic masking covers only known patterns, for example email addresses and common access token formats. Those logs are packaged, along with configuration state and environment details, into the `.zip` file known as the diagnostic report. Although that report leaves conversations out, its files should be read through before it goes to anyone.